**Design note: syncing Claude Enterprise token usage into a warehouse**

*Context.* The job copies daily token usage from the legacy endpoint `GET /v1/organizations/analytics/usage_report`, which is available on a Claude Enterprise plan with a `read:analytics` API key. A new integration would target `GET /v1/organizations/analytics/usage`.

*Storage key.* The response's `data` array lists time buckets oldest first, one per `bucket_width` interval and no more than `limit` per page. A bucket runs from an inclusive `starting_at` to an exclusive `ending_at`, both RFC 3339, so the job keys stored records on `starting_at`. Intervals without data still arrive, with an empty `results` list, so the job needs no gap filling.

*Watermark.* `data_refreshed_at` is the timestamp of the newest data refresh that a request reads. The first page determines it, and later pages return the same value unless the first page returned null. Buckets beyond this watermark are incomplete. The job therefore makes one request to learn the watermark, then sets `ending_at` to that value or earlier for the real pull.

*Null watermark.* A null `data_refreshed_at` means that no export yet covers any part of the requested range, and every bucket's `results` list is empty. The job writes nothing in that case, so that missing exports are not stored as zero usage.

*Schedule.* Data is typically refreshed every 4 hours, so the job runs on that rhythm.

*Revisions.* A bucket before the watermark is still open to change. Values can be revised as late events arrive and reconciliation runs, until about 7 days after the end of the calendar month that the usage falls in. Values for October 1, for example, can change until about November 7. The job re-fetches and overwrites a month's buckets until that window passes, and only then marks the month final.